Some Claude Code skills need long, detailed background that Claude has to consult only occasionally. Writing all of it into the skill's main file, `SKILL.md`, would make that file long. The alternative is to place the detail in a separate file in the same folder and link to it from `SKILL.md`, so that Claude opens it only when the depth is needed. That companion file is `reference.md`.